A truncated reply and an exceeded rate limit reach Python code by different paths in the Anthropic SDK. Truncation is a successful Claude Messages API response, detected through `response.stop_reason`. A rate limit (429) or server error (500) is a failed request, so the call is wrapped in `try` and the status is read from `e.status_code` after catching `anthropic.APIStatusError`.

```python
try:
    response = client.messages.create(
        model="claude-opus-5-6",
        max_tokens=1024,
        messages=[{"role": "user", "content": "Hello!"}],
    )
    print(response.stop_reason)
except anthropic.APIStatusError as e:
    if e.status_code == 429:
        print("Rate limit exceeded")
    elif e.status_code == 500:
        print("Server error")
```